**Writing the dispatch logic for my agent loop: a background result is ready. How do I decide which message carries it?**

Look at Claude's last response. For async tools on Claude's Messages API, a late result is the delayed `tool_result` of a call first answered with `status: "running"`, and its placement works like this:

- If the response called tools, add the late result to the message that answers those calls.
- If the response ended the turn and wasn't empty, the late result can be the entire `user` message, with no text.

Two cases don't fit either branch and follow separate rules: an empty response, and a response with a server tool call or an MCP connector call that has no result yet. Detect those before applying the two branches.